**Q: To be thorough, I'm planning to register everything with the session tool runner: our three custom tools plus bash, read, write and the other built-ins. Any harm in that on a Claude Managed Agents cloud environment?**

Yes, real harm. The built-ins belong to the agent toolset (`agent_toolset_20260401`), and in a `cloud` environment Anthropic runs them for you, with bash and the file tools on the session's container. If you pass that toolset to the SDK's session tool runner, the sandbox's commands would execute on your own machine as well. Never do this on a cloud environment.

Your three custom tools are a different matter. The runner, available in Python, TypeScript and Go, should receive every custom tool that this client answers, so register all three of them.